**Withholding a confirmation stops less than expected**

A developer might assume that declining to answer a confirmation request puts the whole agent on hold. Only the waiting call is held, and everything else the agent is doing goes on. That makes an unanswered approval an unsafe way to pause an agent in a Claude Managed Agents (beta) session that has async tools enabled, since the feature exists to let work continue around open calls. Clients for such sessions must be ready for all of the agent's custom tools and for any call that might ask for confirmation.